Where should code run once a Windows developer has signed in to the Claude API through the `ant` CLI? If the sign-in happened in Windows Subsystem for Linux (WSL), the code belongs there as well, because running it in WSL is what lets it locate that sign-in. Getting the CLI onto Windows this way means opening WSL and running the curl install command there:

```bash
curl -fsSL https://platform.claude.com/install/ant.sh | sh
```